**Asked tersely:** Session status during a workflow run. What values should I expect, and when?

**Answer:** For Claude Managed Agents (beta), expect `running` for as long as the workflow run is running. A workflow run is the server's background execution of a program that the agent wrote, and its agents work in session threads. The status stays `running` even in moments when none of those threads is working.

The session becomes `idle` with stop reason `requires_action` when two things are true together: no thread is working, and a thread is waiting on your client. If one thread waits on you while another is still working, the session can keep showing `running`. A paused run is different, because it doesn't keep the session `running`. An idle alone never proves that the work is done.